A manufacturing company recently changed some employees' email addresses in its central staff directory. Sam, who runs identity systems there, worries that those people could be shut out of Claude around the upcoming move from Standard and Premium seats.

The worry is justified for organizations that use SCIM provisioning with Claude Enterprise. Once SCIM is enabled, the identity provider (IdP) is the source of truth for user accounts. Claude accounts are associated with user emails, so a user whose email has changed in the IdP could lose Claude access.

Before the Claude Enterprise seat migration, Sam should confirm that all of the company's Claude Enterprise users are listed in the IdP. While going through the list, he should pay particular attention to the employees whose addresses were changed.